A warehouse chatbot built on Claude has a stock-lookup tool, and its developer plans to spend a week polishing how that tool is described. Before starting, she wonders whether her test questions depend on the tool at all.

A direct check exists, and it belongs ahead of any hillclimb, the cycle of editing a Claude-powered app and rerunning a fixed eval. She disables the mechanism she intends to tune, here the lookup tool, and reruns the eval. If the score barely drops, the eval isn't measuring that mechanism, and no amount of tuning will show up in it. In that case, a different eval or slice of cases, one where the tool actually drives the score, is the better thing to climb on. The same test works for a memory store or a file the agent is meant to read.